A report on rate limits can be requested from Claude Platform for a whole organization or for its workspaces, and filters can be applied to the request. An internal dashboard showing limits per workspace, for example, could draw on these report endpoints. They belong to the Rate Limits API, documented at `https://platform.claude.com/docs/en/manage-claude/rate-limits-api.md`.